**When PR Steward reads your settings**

PR Steward, the Claude Code agent that addresses review feedback and attempts to fix failing checks and merge conflicts on GitHub pull requests you open, reads your personal settings at the moment it starts on a pull request. Those settings are under **PR Steward** in **Settings > Code** on claude.ai. Because of this timing, a change that you make there applies to later starts.